A regional theatre wants one catalogue of the scripts and set drawings attached to its chats and stored in its projects. The developer has three kinds of identifier and assumes that each needs a separate download route.

The file endpoints of the Claude Compliance API, under `/v1/compliance/apps/chats/files/*`, cover more than the path suggests. They accept:

- IDs listed in the `files` array
- IDs of project files, including `claude_proj_file_...` IDs
- the `claude_file_...` form found in a chat message's `generated_files` array

A project file therefore goes to the same endpoints as an entry from `files`. The exception is the other form in `generated_files`: a `claude_gen_file_...` ID is rejected with a 400 `invalid_request_error`. To fetch content or metadata for anything in `generated_files`, the catalogue uses `/v1/compliance/apps/chats/generated-files/*`, which takes every ID in that array.